# Planning checklist: offering ZDR or EFS to end customers alongside Claude API user profiles

Use this list when your platform serves end customers (customers who use Claude through your product) and you are considering offering them zero data retention (ZDR) or Enterprise Frontier Safeguards (EFS). User profiles let Anthropic tell each end customer's Claude API traffic apart, and ZDR can add a step to their setup.

**Before committing to ZDR**

- [ ] Identify how you reach Claude. If it is through a cloud platform, ask your account team whether you can offer ZDR before you do anything else toward it.
- [ ] Determine whether the extra setup step applies. It does when you offer end customers ZDR in promptable offerings on certain models.

**If the ZDR step applies**

- [ ] Accept the terms that cover your end customers' traffic. This comes ahead of the next two items.
- [ ] Settle who handles eligibility. If Anthropic told you that your end customers apply to Anthropic for ZDR, you don't check them yourself. Otherwise, check which end customers are eligible.
- [ ] Split your traffic into workspaces.

**Scheduling**

- [ ] Assign the ZDR work an early start if that suits you. It can begin before you finish creating user profiles, sending their IDs on requests, or checking that requests carry them.

**If you plan to offer EFS**

- [ ] Accept the Enterprise Frontier Safeguards terms, which is part of offering EFS to your end customers.